`enforcement_status` and `enforcement_actions` are the two Claude Platform user profile fields to compare between polls. Anthropic sends no webhook event when an enforcement action (a restriction or ban) opens or ends, so list your profiles at regular intervals and check both fields against the values from your previous run. When you list with the `restricted` and `banned` filters, a profile that disappears has two possible explanations: it shows no open action, or it was deleted.